**Reading a refusal's category from a beta message in C#**

To find the category of a refusal on a beta message from the Claude API, C# code first confirms that the stop details really describe a refusal. That check became necessary on 2026-12-22, when version 13.25.0 of the Anthropic C# SDK made `StopDetails` on beta messages a union of several possible types. One expression handles both the check and the read, giving the category for a refusal and `null` in every other case:

```csharp
message.StopDetails?.TryPickRefusal(out var refusal) == true ? refusal.Category : null
```

The method doing the type check is `TryPickRefusal`.